`/tasks` is a Claude Code command that lists each item running in the background of the current session. From the list you can check on an item, attach to it, or stop it. Running work is not all it shows: subagents (delegated workers inside the session) that have finished are included too.

```
/tasks
```